The `attested_by` object in the Compliance API's Security posture results response identifies the person who attested by user ID only, with no name or email address. Its `user_id` is the same value as the `user_id` of the `actor` on the attestation activity, so the two records can be matched. To turn the ID into a name and email address, call the List organization users endpoint, which gives both for each current member of the organization.